Do squats count as a pulling leg exercise? A human grader checking a workout plan from Claude gets the ruling in writing: deadlifts and rows qualify, whereas squats and presses are pushing exercises and do not. The same instructions demand at least 50 reps each of pulling leg and pulling arm work plus ten minutes of core, permit stretching or a dynamic warmup without requiring it, and rule out any other meaningful exercises. This text is the golden answer, or grading reference, for the workout question in "Building evals", a Claude Cookbook recipe from March 3, 2024.